`created_at` and `email` are two string fields of the `RBACGroupMember` object, which the Claude API returns from Add RBAC Group Member (available to Claude Enterprise organizations only). The `created_at` field is an RFC 3339 timestamp in date-time format that records when the User was added to the RBAC Group. The `email` field is the email of that User.

```json
"created_at": "2024-10-30T23:58:27.427722Z",
"email": "user@example.com"
```